The task board of a catering company occasionally grows duplicate cards. Its server adds a card each time Anthropic reports that a Claude Managed Agents session has gone idle, and the developer tried filtering repeats by arrival time without success.

Managed Agents webhook deliveries can be retried, so one event may reach the endpoint more than once. The value to dedupe on is `event.id`. It identifies the event rather than the delivery, every retry carries it unchanged, and it equals the `webhook-id` header. In Python with Flask, after `client.beta.webhooks.unwrap()` has returned `event`:

```python
if event.id in seen_event_ids:
    return "", 204
seen_event_ids.add(event.id)
```

`seen_event_ids` is the application's own record of IDs it has handled. A repeat is still acknowledged, here with 204, but the handler skips the processing, so no second card appears.